**Four principles of healthy human-agent teams**

Claude Academy's course "Building Effective Human-Agent Teams" names four principles of healthy human-agent teams, meaning teams in which people and AI agents work together. The principles are clear roles, a written north star (a clear goal that everyone can point to), gradual release, and the right information access. Applying all four is a stated learning objective of the course's organizational checklist lesson, alongside identifying the team norms that help multiplayer agents support a team effectively.